Section 5 of Anthropic's claude-tag-plugins Individual Contributor License Agreement v2.2 is titled Original Creation. In it the Contributor represents that each Contribution is their own original creation, and it points to section 7 for submissions on behalf of others. The Contributor further represents that submissions include complete details of any third-party license or other restriction, including but not limited to related patents and trademarks, that they are personally aware of and that is associated with any part of the Contributions.